**Q: Need exact model IDs for a config allowlist: async tools, Claude Managed Agents.**

A: These IDs are supported, all in beta:

```
claude-opus-5-6
claude-opus-5-5
claude-opus-5
claude-opus-4-8
claude-sonnet-5-6
claude-sonnet-5-5
claude-sonnet-5
claude-haiku-5-5
claude-fable-5-2
claude-fable-5-1
claude-fable-5
claude-mythos-5-2
claude-mythos-5-1
claude-mythos-5
```

Make the allowlist platform-aware. All fourteen models are listed for the Claude API and for Claude Models on Google Cloud (Anthropic managed). Claude Platform on AWS lists eleven of them: the three Claude Mythos models (Claude Mythos 5.2, Claude Mythos 5.1 and Claude Mythos 5) are not listed there, so leave those entries out of an AWS configuration. Requests need the beta header `managed-agents-2026-04-01`.